**My slides in Claude Slides are crammed with text because I'm scared I'll forget what to say on stage. Is there somewhere else to put my talking points that the audience won't see?**

Yes, use speaker notes. Claude can write them for a Claude Slides deck, and if you ask for them as a script to read from, you can keep less text on the slides themselves. A request such as "Write speaker notes for each slide as a script I can read aloud" covers it. If you prefer your own wording, type notes under each slide yourself. Whether Claude writes them or you do, the notes never appear on the slide itself.